**Briefing: the NVIDIA Skills plugin**

NVIDIA Skills is a plugin in the Claude marketplace, listed at claude.com/marketplace/plugins/nvidia-skills. The listing names NVIDIA as its maker, and it showed 1,654 installs when it was recorded for this briefing.

The plugin's stated scope is broad, and its stated starting point is narrow. The listing describes the contents as "NVIDIA agent skills for accelerated-computing workflows," and then identifies where those skills begin: vehicle-routing optimization with cuOpt, reached through the cuOpt Python API.

Three problem types are named for that starting area, each by its usual abbreviation in routing work:

- **VRP** is the vehicle routing problem, which asks how to route a set of vehicles so that they serve a set of stops.
- **TSP** is the traveling salesman problem, which asks for the best single tour through a list of locations.
- **PDP** is the pickup and delivery problem, in which items are collected at one location and dropped off at another.

The words "starting with" in the listing set the relationship between the two parts of the description. Accelerated-computing workflows are the overall subject of the NVIDIA Skills plugin, and cuOpt routing for VRP, TSP and PDP is the first area that NVIDIA's skills address. It is also the only specific area that the listing names.